A developer moving a chess-coaching app off an older Claude version keeps two sticky notes on her monitor. One asks how Claude Opus 5.6 and Claude Sonnet 5.6 stack up against each other. The other asks where the exact details of the Claude API are spelled out, since her request code needs checking. She has been searching for one page that answers both.

Claude Platform sends these questions to different references. Performance comparisons between Claude models are in the Models overview, so the first note is settled there. Detailed specifications are in the API overview, which handles the second. Once she has compared the models and chosen one, she opens the guide for it, either the "Claude Opus 5.6 migration guide" or the "Claude Sonnet 5.6 migration guide," and keeps the API overview nearby while editing code.